To inspect the Kubernetes manifests of a Claude Enterprise MCP tunnel before installing them, render the chart to a file first. Change to the folder containing `values.yaml`, put your verified chart version and digest into the OCI reference, and redirect the output into `rendered.yaml`. The Helm command for this job is `helm template`:

```bash
helm template mcp-tunnel \
  oci://us-docker.pkg.dev/anthropic-public-registry/charts/tunnel:<chart-version>@<chart-digest> \
  -n mcp-tunnel \
  -f values.yaml > rendered.yaml
```